**Did Qodo name a specific Claude model, and what did it credit that model with?**

Yes, the model named was Claude Sonnet 4. In Anthropic's customer story, Qodo Product Manager Avishay Bikowsky said: "Claude Sonnet 4 enables Qodo to deliver exceptional results by identifying high-impact code suggestions aligned with company engineering policies and accurately describing code changes in ways that accelerate reviewer comprehension." He credited it with two things, then: suggestions that matter and fit a company's engineering policies, and accurate change descriptions that let reviewers understand a change faster.